**Zero data retention and HIPAA status of session budgets**

Zero data retention (ZDR) is not available for Claude Managed Agents (beta), and that includes session budgets. The one exception is self-hosted Managed Agents under Legacy ZDR. Sessions are stateful resources, and their transcripts persist until you delete them. Managed Agents is not eligible for HIPAA either, a status that holds for all of its sub-features. The endpoints covered are `/v1/agents`, `/v1/sessions` and `/v1/environments`.